**Q: Is there a blanket switch for Unix sockets in the TypeScript Agent SDK sandbox, rather than listing paths? And does it do anything extra on Linux?**

Yes to both. `allowAllUnixSockets` is a boolean in `SandboxNetworkConfig`, the `network` object of the `sandbox` option in the TypeScript Agent SDK, and it defaults to `false`. Setting it to `true` allows access to all Unix sockets. On Linux it also allows access to VM sockets (`AF_VSOCK`).

```typescript
sandbox: {
  enabled: true,
  network: { allowAllUnixSockets: true }
}
```

Unix sockets can reach system services outside the sandbox: `/var/run/docker.sock`, for example, effectively grants full host system access through the Docker API. The per-path alternative, `allowUnixSockets`, is macOS only.